Sofia is designing a hosted logistics service that customers will connect to Claude Code. She likes the idea of an always-open, two-way link, but customers must sign in through OAuth, and she wants setup to be a one-line `claude mcp add --transport` command.

Claude Code does support remote WebSocket servers for the Model Context Protocol (MCP), the standard that links it to outside tools, and these hold a persistent bidirectional connection. Three needs call for HTTP instead: OAuth, the `claude mcp add --transport` flag, and MCP events. Sofia has two of the three, so she should offer an HTTP server:

```bash
claude mcp add --transport http <name> <url>
```

A WebSocket server would be configured in `.mcp.json` or with `claude mcp add-json`, and its authentication is header-only, which rules out her OAuth sign-in.